**Welcome note for an engineer taking over a Claude in Microsoft Foundry integration**

You are inheriting a recipe-planning app that calls Claude in Microsoft Foundry, and your first project is adding user profiles. A user profile represents one end customer, and sending its ID with a request attributes that request to the customer.

Start by confirming where the deployment is hosted, since everything in this note applies to deployments hosted on Anthropic. Ours is one of those. Should you ever work on a deployment hosted on Azure, get in touch with the Anthropic account team before sending any user profile IDs.

Don't look for profile management on Foundry itself, because the `/v1/user_profiles` endpoints aren't available there. Our profiles get created in an organization on the Claude API. That organization's credentials serve only to manage the profiles, while requests to Claude keep using the Foundry credentials.

The organization that holds our Foundry resource has to be linked before the IDs work, and the Anthropic account team arranges that link. Send them these two values:

1. The Azure tenant ID of the Foundry resource.
2. The ID of the organization that creates the user profiles.

After that, hold off until they confirm the link. Shipping early has a visible cost: while the link is missing, a request that carries the ID of a profile from the Claude API organization returns a `400`.

Once the confirmation arrives, put the ID in a header on each request:

```
anthropic-user-profile-id: uprof_011CZkZCu8hGbp5mYRQgUmz9
```

Choose the creating organization with care before you write to the account team. When end customers are also served on the Claude API, the profiles belong in the organization that serves them there.